**Letting an unfinished call accept results after compaction**

For an async tool call to keep receiving results once a Claude Messages API conversation has been compacted, the older history has to stay in `messages`. This departs from the usual practice of trimming everything ahead of the compaction point. It applies whenever a call was unfinished at that point, and it continues to apply after the call completes. The feature involved is compaction at a token threshold, and the point is marked by the `compaction` block.